**Archiving a service account**

Archiving a service account makes its service account keys stop working. On Claude Platform, a service account (ID prefix `svac_`) is a non-human identity, and its keys act as that identity instead of as the person who created them. Taking that person out of the organization therefore has no such effect: the keys remain valid. The Admin API has endpoints for creating and managing service accounts, and they accept only an access token with the `org:admin` scope.